summarise-responses is a skill in the Paperform plugin for Claude. It finds a form's submissions, filters them (by date, for example) and summarises what respondents said. Any counts in the summary are taken only from the data. The skill is meant for requests such as "summarise responses".